The REVIEW.md file of anthropics/anthropic-sdk-typescript lists findings that a code reviewer reports as Important. One is a violation of the repository's `CLAUDE.md`, and the reviewer is told to quote the rule that was broken. A second is a new public name, parameter or option that the pull request (PR) description does not list. A third is a behavior change that still applies when the PR's feature is switched off.